Victor wrote a small hook, a script that Claude Code runs, which calls Anthropic using the key it reads from `ANTHROPIC_API_KEY`. It worked for months. The day after his diagnostics company's Claude Enterprise organization had the HIPAA configuration applied, the hook stopped authenticating, as did a local MCP server that reads the same variable.

The configuration explains both failures. With the HIPAA configuration applied, unified or earlier, Claude Code removes the credentials it uses to reach Anthropic, such as `ANTHROPIC_API_KEY` and `ANTHROPIC_AUTH_TOKEN`, from the environment of the shell commands, hooks, and MCP servers it starts.

Victor therefore checks every script, hook, and MCP server that Claude Code launches for those variables. Reading `ANTHROPIC_AUTH_TOKEN` instead is no fix, since Claude Code removes that one too.